**Years of data pulled for the S&P Global IB/M&A tear sheet**

The segments-and-financials query in the investment banking / M&A reference of S&P Global's tear-sheet skill asks for two different spans of history. For revenue by segment, Claude pulls the last 2 fiscal years, since two years are needed to compute year-over-year (YoY) growth. For the company's financials, Claude pulls the last 4 fiscal years but displays only 3. The earliest of the four is used solely to compute YoY growth.